The import wizard in Claude Desktop gained a direct claude.ai sign-in option in v1.32885.1, released on 2026-08-18 for third-party (3P) deployments. A user could sign in to claude.ai from inside the wizard to fetch their data export. With this option, downloading the export zip by hand was no longer a necessary step.